**Lesson: the sequence for shrinking a multi-install MCP tunnel**

In Claude Enterprise, one MCP tunnel can be served by several installs, each a copy of the tunnel stack on its own cluster or host. Retiring one of them has its own procedure, which leaves the tunnel and its connectors in place. That procedure is only for a tunnel that keeps at least one other install. When the final install goes, you remove the tunnel itself instead.

The procedure has three preparation steps and four removal steps.

*Preparation, while the departing install still runs:*

1. Record which installs share a certificate authority (CA).
2. Move the CA, if you are removing a Docker Compose first host and added hosts that use its certificate stay.
3. Prove that a remaining install serves calls.

*Removal:*

4. Stop the departing install.
5. Revoke its tokens.
6. Revoke its CA if nothing else uses it.
7. Delete its credentials.

Step 3 is the gate between the two groups. Any connected tunnel client can receive a request, so a successful tool call may have been served by the install that is leaving. Repeat the call until the `mcp-proxy` log of a remaining install shows `request completed` with status `200` or `202`, and read that log with the remaining install's own cluster context, name and directory. Skipping the test is allowed only when calls already fail on every install.

Step 5 belongs to an Owner (Owner or Primary Owner), who looks up the departing install's own connect token and any setup token it got by name on the tunnel's page and revokes them. A connect token that another install shares is the exception. Keep it through step 7, and replace it on that other install as the very last action.